Each evening an astronomy club's app asks the Claude API for a stargazing summary, and tonight the response is a 503 saying the workspace's encryption key could not be reached. The developer's code treats any key-related error as permanent and gives up.

This one deserves another attempt. `cmek_key_unreachable` is the 503 error for customer-managed encryption keys (CMEK), returned when Anthropic couldn't reach the workspace's key, and its message says to try again shortly. The handler should retry the request. That sets it apart from the 400 errors `cmek_key_disabled` and `cmek_key_network_blocked`, which call for a fix to the key, its access or its network rules.

Retrying has a stopping point. If the 503 continues, the developer checks that the key is available in the key management service, or contacts Anthropic support.